**Worked Example: A Negotiation Day with the Legal Plugin for Claude**

Consider a commercial counsel who has a contract negotiation on the afternoon calendar. Commercial counsel are one of four groups for which the Legal plugin in the Claude marketplace is built, alongside product counsel, privacy/compliance teams and litigation support teams.

**Setup already done.** The team has connected its document management, chat and project tracking tools via MCP (Model Context Protocol), which the plugin supports as a way to gain richer context.

**Morning.** Counsel starts with a daily brief:

```
/brief
```

The `brief` skill generates contextual briefings for legal work, and one of its uses is a start-of-day scan of legal-relevant items across email, calendar and similar places. A daily brief is one of three kinds that the command offers. The other two are topic research and incident response.

**Before the meeting.** Preparing for the negotiation is a job for a different skill, `meeting-briefing`, which prepares structured briefings for meetings with legal relevance. Contract negotiations are among its named uses, as are board meetings and compliance reviews.

**After the meeting.** The same `meeting-briefing` skill tracks the action items that result from the negotiation.

The two briefing skills therefore divide by subject: `brief` covers the day, a topic or an incident, and `meeting-briefing` covers a meeting and its follow-ups. The plugin's listing says that licensed attorneys should review all outputs, and both briefings are included in that.